**A conversation about one Vault and three installs**

Two engineers were setting up HashiCorp Vault as the store for vault credential secrets on three self-hosted Claude Managed Agents servers.

"All three `secret_store` blocks start with the same settings," said Marco. "`type: hashicorp_vault`, an `address` like `https://vault.internal:8200`, and a `prefix` like `cma-server/prod/`, with a different prefix per deployment. Can I list every login method and let the server choose?"

"No, set exactly one," said Lena. "It's `approle`, `kubernetes`, or `token_file`. The Docker Compose stack gets `approle`. The server logs in with `role_id` and a secret ID that it reads from `secret_id_file`, for example `/run/vault/secret-id`. A plain host works that way too."

"The second server came from the server Helm chart, so that one is `kubernetes`."

"That method doesn't work with the chart. It logs in with the pod's service account token, and the chart gives the server's pods none. Use `approle` there as well. Put the secret ID in a Secret in the server's namespace and name that Secret in `server.extensionFiles.secretName`. Each key becomes a file under `/run/cma-server/extension-files/`, so a key called `secret-id` needs this setting:"

```yaml
approle:
  role_id: <role-id>
  secret_id_file: /run/cma-server/extension-files/secret-id
```

"And the third, our own Kubernetes install?"

"Its server pod has a service account token, so `kubernetes: { role: cma-server }` fits. Bind the Vault Kubernetes role to the server's namespace and service account. Don't bind it to `cma`, which is the sandboxes' namespace."

Marco asked what `token_file` was for. Lena explained that it covers any other Vault login method: Vault Agent runs beside the server and writes its token to the named file, such as `/run/vault/token`.